**Holding the merge queue during the switch to enforcement**

A passing check left over from observe mode can remain on an open GitHub pull request even though the policy is now enforced. It can stay until someone triggers a rerun, so such a pull request should not enter the merge queue before then. Skipping the rerun doesn't guarantee avoiding charges: some skipped pull requests get evaluated later, which can start billed runs. Both effects follow the removal of the `mode: observe` line from a Claude Approvals policy in `.claude/approvals.yml`.